Every Friday a business reporter plans the next week's coverage, and he wants a way to look up corporate events, both a particular one and those still ahead. A colleague has also told him that some events come under the Third Bridge name, and he wonders whether those are looked up the same way.

The Aiera plugin in the Claude marketplace, whose description includes live events among Aiera's financial data, lists three general event tools:

```
find_events
get_event
get_upcoming_events
```

For his weekly planning, `get_upcoming_events` is the one named for what lies ahead. Third Bridge events are handled separately, through their own pair of tools:

```
find_third_bridge_events
get_third_bridge_event
```

That makes five event-related tools in the Aiera plugin. Both groups have a "find" tool and a "get" tool for a single event, while only the general group lists a tool for upcoming events.